Agent infrastructure was the job that Claude Managed Agents took on in one prize-winning entry to Anthropic's Built with Opus 4.7 hackathon. That entry addressed factory maintenance, with five agents watching live signals from machines and producing a work order when a failure is detected or predicted. Its builders, Idriss Benguezzou and Adam Hnaien, received the Best Use of Claude Managed Agents prize for it. The project is called ARIA, short for Adaptive Runtime Intelligence.